An engineering manager is deciding whether to adapt the Claude Cookbook's chief of staff agent, and she first wants to know what it does between receiving a question and producing a file. The activity log from the example's final run answers that. The notebook uses the Python Claude Agent SDK and sets its model to `claude-opus-5-5` (Claude Opus 5.5). The request was `/budget-impact hiring 3 senior engineers`, with the insights to be saved in `hiring_decision.md` under `/output_reports`.

The logged order was:

1. Two `Glob()` calls, then four `Read()` calls by the main agent.
2. One `Task()` call, which is delegation to a subagent, a specialist with its own instructions, tools and separate context.
3. One `Bash()` call and three more `Read()` calls.
4. One `Write()` call that saved the report.

The log records a single run, which moved from gathering context to delegating, analyzing and writing.